**Q: The name `subject_prefix` made me assume prefix matching, but a colleague says that on Anthropic's Terraform federation rule it's exact unless I add a star. Is she right?**

She is. On the `anthropic_federation_rule` resource, `match.subject_prefix` is compared with the `sub` (subject) claim of the verified JWT. The comparison is an exact match unless the value ends with `*`, and only then does it become a prefix match.

The provider's documentation gives this example value, which has no trailing `*` and so has to equal `sub` exactly:

```terraform
match = {
  subject_prefix = "repo:my-org/my-repo:ref:refs/heads/main"
}
```

A wildcard-only value like `*` doesn't meet the rule's requirement that `match` include at least one of `subject_prefix`, `claims` or `condition`.